**I'm auditing our codebase before moving to Claude 4.6. We put partial assistant text at the end of requests all over the place. How should I sort those call sites?**

Group them by purpose. That partial text is a prefill, which Claude 4.6 and later models and Claude Mythos Preview reject with a 400 error on the last turn. Five uses are common, each with a replacement:

- **Format control:** ask for the structure directly, or use structured outputs.
- **Skipping preambles:** add a system prompt instruction, XML tags, structured outputs, or tool calling.
- **Avoiding bad refusals:** prompt clearly in the `user` message.
- **Continuing partial responses:** quote the interrupted text in a user message, or retry if there's no UX penalty.
- **Context hydration and role consistency:** move reminders into the user turn, or supply them through tools or during context compaction.